**Synthesized assistant messages have no output breakdown (TypeScript Agent SDK)**

Some assistant messages in the Claude Agent SDK for TypeScript, such as API-error messages, are synthesized by Claude Code itself. The `Usage` token statistics on those messages contain no category breakdown of billed output, so there is no object from which to read `thinking_tokens`. The field that comes back as `null` in this case, introduced with TypeScript SDK v0.3.228, is `output_tokens_details`.

```typescript
// Field of Usage
output_tokens_details: BetaOutputTokensDetails | null;
```